Third-party content, meaning tool output, retrieved documents, and similar material, stays out of mid-conversation system messages in the Claude Messages API. A `role: "system"` entry in `messages` is treated as coming from the application operator. Outside material goes in a `tool_result` block instead:

```json
{"type": "tool_result", "tool_use_id": "toolu_01", "content": "12 passed, 0 failed"}
```

The one kind of input to relay in the system role is what the conversation's own end user typed, a pattern not used on Claude Sonnet 5.5 or Claude Haiku 5.5.